**Admin consent link for Claude for Outlook**

The admin consent link grants Microsoft Graph consent, the one-time tenant-wide approval that lets Claude for Outlook read mail and calendar data. A Global Administrator or Cloud Application Administrator opens it in a browser where they are signed in to the Microsoft 365 tenant, then selects Accept on Microsoft's permissions screen.

```
https://login.microsoftonline.com/organizations/v2.0/adminconsent?client_id=c2995f31-11e7-4882-b7a7-ef9def0a0266&scope=https://graph.microsoft.com/Mail.ReadWrite%20https://graph.microsoft.com/Calendars.Read%20https://graph.microsoft.com/User.Read%20offline_access&redirect_uri=https://pivot.claude.ai/auth/callback
```